**Q: I'm pretty new to Claude Code, and we use it through Microsoft Foundry. What do I need to do before I can try this Code Mode thing?**

Anthropic's November 23, 2026 changelog entry gives three steps for Code Mode, the experimental feature in which Claude combines related tool calls into one piece of JavaScript. First, update Claude Code to version 2.1.331 or later. Second, check the requirements for the feature. Third, launch Claude Code with Code Mode turned on:

```
CLAUDE_CODE_EXPERIMENTAL_CODE_MODE=1 claude
```

These steps apply to terminal sessions on Microsoft Foundry, and they are the same on Amazon Bedrock, Google Cloud's Agent Platform, and Claude Platform on AWS.